Notice requirements for auto-renewal depend on which state's law governs a contract. California, New York and Illinois are singled out as having specific consumer/B2B notice rules, cited as "CA GBL §17600-17606", NY GBL §527-a and IL 815 ILCS 601, with other states described as varying. These citations come with a `[jurisdiction — verify]` tag, and they appear in the jurisdiction delta check that the vendor-agreement-review skill in Anthropic's claude-for-legal repository gives Claude for comparing governing law with a playbook.